A newly hired coder drafts nine diagnosis codes for one short office visit with an older patient and wonders whether thoroughness has gone too far. The `icd10-cm-skill` in Anthropic's Claude for Healthcare plugin gives a yardstick: a correctly coded outpatient encounter is short, usually 1 to 4 codes. A longer draft, it says, means the coder is coding the problem list rather than the encounter. The fix is to cut anything that wasn't actually evaluated, managed or treated at this visit. Under the skill, a medication refill or "stable, continue current plan" counts as managed, so those conditions stay. Conditions mentioned only as history and not treated that day come off. The new coder can go through the nine entries and keep only those that the visit dealt with.